**The Market Cap Date-Stamp rule**

Market Cap Date-Stamp is a rule in the `earnings-preview-single` skill of the S&P Global plugin (anthropics/financial-services). When Claude reports a company's market capitalization, it uses the `retrieval_date` stored in `peer-market-caps.csv`. If that date differs from the report date, the appendix says so. In this sample row the retrieval date is 2026-02-19:

```
ticker,market_cap,retrieval_date,source
D,55900000000,2026-02-19,get_capitalization_from_identifiers(identifier='D',capitalization='market_cap')
```